**Replacing a side spreadsheet of who asked what**

Support staff at an online woodworking school match Claude calls to students by copying timestamps into a spreadsheet. With OpenTelemetry tracing, the Claude API spans (the API's trace records for a request) can carry the student's ID directly.

Send a `user.id` entry as baggage, the key-value pairs in a W3C `baggage` header. In the Anthropic Python SDK, attach it around the call, with the W3C baggage propagator registered:

```python
from opentelemetry import baggage, context

client = Anthropic()

token = context.attach(baggage.set_baggage("user.id", "4f2a"))
try:
    message = client.messages.create(
        model="claude-opus-5-6",
        max_tokens=1024,
        messages=[{"role": "user", "content": "How do I cut a dovetail joint?"}],
    )
finally:
    context.detach(token)
```

The `finally` block detaches the entry even when the call fails. Choose an opaque value like `4f2a`. To protect user privacy, the API drops any `user.id` that contains an email address. It also sets no `user.id` for organizations that have a HIPAA or FERPA data-handling restriction with Anthropic.